**`_spawn()` in the Daytona demo**

`_spawn()` is the function in the claude-quickstarts Daytona demo that runs commands in each fresh Daytona sandbox. It runs `pip install` there, which adds 10 to 15 seconds before the runner starts. For production, the README advises baking the SDK into a custom Daytona image and dropping that line. The two commands `_spawn()` runs in the sandbox are constants, so nothing from a webhook or a work item is interpolated into a shell command.